Attribution and rate limits are two built-in safeguards on the write tools in Claude's Microsoft 365 connector. Rate limits are per user and apply to writes, sends, and recipients. Attribution means that emails Claude sends include a header identifying them as agent-initiated. The tagging covers email only: file writes, calendar writes, and Teams messages aren't currently tagged.